**Seeing what one agent in a dynamic workflow is doing**

A contract review is spread across many agents, and you'd like to watch the run as a whole and also inspect the agent handling one particular contract. Claude Managed Agents, in beta, supports both views for dynamic workflows (the `multiagent_20261001` type, absent on Amazon Bedrock). Events about the run show up on the event stream of the session. The work of any single agent is found in its session thread, which you can list, read or stream.